A newly independent advisor has hooked up her client database but has no meeting-recording tool yet, and she asks whether the part of her prep about client relationships will come back blank. In the `/pre-meeting` skill of Anthropic's Claude for Financial Advisors plugin, the Relationship Signals section populates from whichever of the meeting-intelligence tool or CRM notes is available. It does not wait on both, and it never blocks on a task list that is empty or unmaintained. Her CRM notes are enough.

If both sources are unavailable, Claude keeps the section in the document and marks it under the skill's Connector Placeholder Convention:

```
— pending [meeting-intelligence tool / CRM notes]
```